Transcript Genius is the AI-powered transcript analysis platform built by Steno, a legal support services company. Steno chose Claude 3 Opus, on the Claude Platform, to drive it. With Transcript Genius, attorneys can search, analyze and interrogate their firm's entire repository of legal transcripts, the records that capture proceedings such as depositions.